Events kept streaming in from a genealogy app's record-matching agent ten minutes after the developer had hit the brakes on it, and he filed it as a bug. He had called this from the Python SDK:

```python
client.beta.deployments.pause(deployment.id)
```

The behavior is expected. The agent runs as a scheduled deployment, a beta feature of Claude Managed Agents in which a cron schedule starts sessions autonomously. Pause acts on the schedule: from the moment of the call, scheduled triggers are suppressed and `paused_reason` becomes `{"type": "manual"}`. A session that an earlier deployment run had already started is outside its reach and carries on. The events he saw came from that earlier session, whose progress he can keep following through the session event stream or webhooks.